**Q: How do I find past meetings by topic with the Zoom plugin for Claude, and how do the result pages work?**

Use `search_meetings` on the main Zoom MCP server. The plugin's tool reference describes it as a read-only tool for semantic meeting discovery, with the verified scope `meeting:read:search`. Every parameter is optional:

- `q` is the search query keyword.
- `from` and `to` are UTC start and end datetimes.
- `page_size` sets results per page, with a default of `50` and a maximum of `300`.
- `next_page_token` is the pagination token, which expires in 15 minutes.

```json
{
  "q": "roadmap",
  "page_size": 100
}
```

When paging through results, use each token before its 15 minutes run out.